## How to check a Claude Code plugin marketplace before you share it

A Claude Code plugin marketplace is defined by `marketplace.json`, which holds the marketplace's name, its owner, and one entry per plugin. Every entry carries a `source` that tells Claude Code where to get the plugin. Checking a marketplace takes two stages, because validation and real use expose different problems.

### Stage 1: validate the file

```bash
claude plugin validate <path>
```

Read the errors and warnings that come back. If you see `plugins.i.source: Invalid input`, the `source` object of that entry fits none of the source types that Claude Code recognizes. Correct the object and repeat the command until it passes.

### Stage 2: install and load the plugins

A pass from the validator doesn't promise a working plugin. Installation and loading come later and can fail on their own. One example is a `source` that is well formed but that Claude Code can't fetch. To find such failures, register the marketplace with `claude plugin marketplace add`, install its plugins, and then run:

```bash
claude plugin list
```

Any plugin that failed to load appears in this output together with its error. That error text is your starting point for a problem that the validator never reported.

### What each result tells you

| Result | Conclusion |
| :- | :- |
| `Invalid input` on a `source` | The source object matches no known type |
| Validation passes | Install-time and load-time errors remain possible |
| `claude plugin list` shows an error beside a plugin | That plugin failed to load |